Priya's market-research app launches background helpers whenever a user submits a question. One question produced an endless stream of new helpers that never stopped.

Her app uses a `UserPromptSubmit` hook in the Claude Agent SDK to spawn subagents. Such a hook can loop forever. One way it happens is that a background subagent reports back, the hook runs again, and it spawns more subagents. The fix for this case is a shared variable that caps how many times the hook spawns subagents, reset when the app sends the user's next prompt. In TypeScript:

```typescript
let spawnCount = 0;

const onPrompt: HookCallback = async (input, toolUseID, { signal }) => {
  if (spawnCount >= 1) return {};
  spawnCount++;
  await startResearchHelpers(); // her own function
  return {};
};

// In the app, before sending the user's next prompt:
spawnCount = 0;
```

The cap of one is Priya's choice. Any other path that reruns the hook needs its own handling.